**Lecture excerpt: following a request through the Anthropic SDK middleware chain**

Picture three layers. At the top is the Anthropic SDK, which your code calls. At the bottom is the HTTP client, which puts the request on the network. Middleware, the functions you register to intercept requests and responses, fills the space between them. Let us register two and name them A and B.

Each function receives the outgoing request and a next handler. For A, the next handler is B. For B, which is last, the next handler sends the request with the HTTP client. So the request moves from the SDK to A, from A to B, and from B to the HTTP client. The response retraces that path backward: first B, then A, then the SDK.

Now look inside one function. It divides into three parts. Whatever precedes the forwarding call, which is `call_next(request)` in the Python SDK, runs on the way out. The forwarding call itself passes the request on. Whatever follows runs on the way back. The function closes by returning a response.

A student once asked whether that must be the same response the next handler supplied. It need not be. A middleware can return a replacement, just as it can forward a replacement request on the way out.

One more element completes the picture: the loop. The whole trip from SDK to HTTP client and back is a single attempt. When the SDK retries automatically, the request travels through A and B again. If A logs and B times, a call that took two attempts produces two log records and two timings. Your own code sees none of these intermediate trips, because the SDK returns the result to it after the last attempt.